**Q: Quick format question on the Claude Agent SDK: when a user ticks two boxes on one of Claude's questions, is the answer a list or a string?**

Either works. For an `AskUserQuestion` question (Claude's clarifying-question tool) with `multiSelect` set to `true`, the value in the `answers` object can be an array of the selected labels, or those labels joined with `", "`, a comma followed by a space. The key is still the question text. As an array:

```json
{ "Which sections should I include?": ["Introduction", "Conclusion"] }
```

As a joined string:

```json
{ "Which sections should I include?": "Introduction, Conclusion" }
```

Both forms report that the user chose Introduction and Conclusion.